To make GitHub block a merge until enough humans have approved an agent-authored pull request, a maintainer marks the status `agent-approval-check` as required on the protected branches. That commit status stays `pending` while approvals fall short of the `required_approvals` input and turns to `success` when the count gets there. Reviewers can see what remains to be done in a sticky PR comment. Both the status and the comment are posted by Agent Approval Check, a GitHub Action in anthropics/claude-code-action.